**Q: I'm checking some cost figures from around the Claude Fable 5.1 launch. What were the per-token rates then, caching included?**

Claude Fable 5.1 launched at these prices, in USD per million tokens:

| Token type | Price |
| --- | --- |
| Input | $10 |
| Prompt cache write, 5-minute duration | $12.50 |
| Prompt cache write, 1-hour duration | $20 |
| Prompt cache read | $0.25 |
| Output | $50 |

A cache write stores a prompt prefix for reuse, and a cache read reuses it on a later request. At these rates, a read on Claude Fable 5.1 costs 0.025x the input price. Cache read prices differ by model, so don't carry the $0.25 figure over to another one.